**What actually happens in the parameter step of the scientific-problem-selection workflow?**

In the scientific-problem-selection skill of Anthropic's Bio-Research plugin (in the knowledge-work-plugins repository), that step is Phase 5 of the Skill 9 Meta-Framework, the workflow that walks a researcher through Skills 1-8. It is called Parameter Strategy, uses Skill 4, and is estimated at about 2-3 days. You inventory all of the project's parameters, sort them into fixed and floating, and assess whether the project is over-constrained or under-constrained. From there you select a strategic fixed parameter and plan flexibility for contingencies. The phase ends with a Parameter Strategy Document of 2 pages.